**Comparison: by_asset and by_wallet modes in Tres Finance ERP rule design**

An organization on the Tres Finance platform has a cost basis mode. In `by_asset` mode, inventory is tracked per asset across the whole organization. In `by_wallet` mode, it is tracked per wallet. The tres-erp-rule-suggestions skill in the TRES Finance plugin for Claude Code shapes its Step 4 questions, asked before any rule is proposed, around this mode.

| Topic | `by_asset` mode | `by_wallet` mode |
|---|---|---|
| What Claude walks through | Asset classes | Wallets |
| How items are grouped | Similar assets together | By purpose |
| Inventory question | Which inventory account does each asset class map to? | Which inventory account does each wallet map to? |
| Gain/loss options | Global, or per asset group | Per wallet, or per wallet group |

For gain/loss, the skill has Claude ask the user which option applies. It also has Claude ask about fee accounts: should fees go to one generic account, or to one account per chain?

The inventory answers become rules that set the `inventory_account` field, and the skill marks one constraint on them as critical. By default, each inventory rule should target exactly one asset class. According to the skill, putting several asset classes in a single inventory rule will break reconciliation, so classes are combined only when the client explicitly requests it and gives a clear reason. Grouping similar assets during the conversation therefore does not mean merging them into one rule. Related assets with low volume that do not warrant a rule of their own are left to fall through to the default catch-all rule.